SEP-2149 §1.5 is where the detailed escalation procedure for Model Context Protocol (MCP) Working Group and Interest Group disputes is defined. SEP-2148, the MCP Contributor Ladder created on 2026-01-15, refers to it rather than spelling the procedure out. Among its provisions is the designation of a Core Maintainer without shared organizational affiliation to resolve the issue. SEP-2149, titled MCP Group Governance and Charter Template, is the companion proposal that defines how those groups operate.